**Which CLI version stops the `async_tools` false alarm?**

*Terse version: deployment untouched, `ant apply` refuses it, someone mentioned `async_tools`.*

Update the `ant` CLI to 2.18.0 or later. Some older versions read the `async_tools` field in the Claude API's deployment response as an edit, so `ant apply` refused deployments that nobody had changed.

Expect one kind of refusal to remain after the update. From 2.18.0 on, `ant apply` refuses a deployment that was paused or unpaused since its last apply, even when the server paused it after a failed run. Whenever that happens, verify that nobody made other changes to your resources, then pass `--force` for that single apply and leave it off later runs.

```bash
ant apply --force
```